**Q: One of my MCP tools goes over the 128-character name limit in Claude Code. I didn't write the server, so am I stuck waiting on the author?**

That depends on how the server is installed. The limit applies to the full name, such as `mcp__<server>__<tool>`, so a shorter server name helps too.

* If the server is in your MCP configuration, rename it there, for example `db` in place of `analytics-database`. Then update whatever refers to the server or its tools by the old name, such as permission rules and hook matchers.
* If a plugin bundles the server, the full tool name also includes the plugin name. Ask the plugin's maintainer to shorten the server or tool name.

Anyone who maintains the server can shorten the tool's name directly.